Meeting information in the Zoom Meeting SDK's full-page Client View is fetched after the join succeeds. The quick start calls `ZoomMtg.getAttendeeslist({})` and `ZoomMtg.getCurrentUser()`, reading the current user from `res.result.currentUser`. Both calls sit in the `success` callback of the join, which also has an `error` callback and needs `signature` (supplied by the auth endpoint), `meetingNumber`, `userName` and `passWord`. The method taking those arguments is `ZoomMtg.join()`.

```javascript
ZoomMtg.getCurrentUser({
  success: (res) => console.log('Current user:', res.result.currentUser)
});
```